A technical writer copied a folder of reusable instructions from a colleague, upgraded his coding assistant, and found that one entry no longer appeared among those offered. The folder name looked ordinary at a glance, but it had been pasted from a chat message.

The likely cause is a loading rule that Claude Code introduced in version 2.1.299. A skill or command is no longer offered when its file or folder name contains hidden characters, direction-changing characters, blank-like characters, `<` or `>`. It stays unavailable until it is renamed. A `name:` value containing such characters is ignored as well.

To get the entry back, the writer retypes the file or folder name by hand so that no invisible character survives, and removes any angle brackets. If the skill sets a `name:`, he cleans that value too, since Claude Code disregards it otherwise.